A token from a person's own login acts as a user, but a token minted through Workload Identity Federation on Claude Platform acts as an identity with no human behind it. The Admin API makes such an identity from a name and the role `developer`, then returns it with `id`, `name`, `organization_role`, `created_at`, and `type` among its fields. This resource is the service account, and its ID starts with `svac_`. In Python, with an `org:admin` OAuth token:

```python
import anthropic

client = anthropic.Anthropic()

service_account = client.organization.service_accounts.create(
    name="inference-worker", organization_role="developer"
)

print(f"id: {service_account.id}")
```